**I asked Claude Security for fixes, but my source files look unchanged. Did it fail?**

Unchanged files are expected, because the Claude Security plugin for Claude Code doesn't apply patches automatically. The flow after a scan goes like this:

1. Run `/claude-security`, pick **Suggest patches**, and choose the findings to address.
2. Look in the report's `patches/` folder, where the reviewed patches are written.
3. Read each patch's note.
4. Apply each patch you accept from your shell with `git apply`, at the root of your repository.

Put each patch in its own pull request. Turning findings into patches requires Git.